**How did Pratham check whether the model's evaluations in the Anytime Testing Machine could be trusted?**

Pratham used an LLM-as-a-judge framework, in which a language model does the evaluating, and measured it against reference data that people had checked. Sravana Chandra, Pratham's AI Lead, explained the setup for the Anytime Testing Machine, the nonprofit's Claude-powered practice assessment system: "We implemented an LLM-as-a-judge framework, benchmarking model evaluations against internally developed golden datasets that were manually validated by subject matter experts." The golden datasets, then, were reference sets that Pratham developed in-house, and subject matter experts validated them by hand.